A software developer who moved onto a game studio's data team notices that AI agents handle the studio's application code well but stumble over warehouse tables with blank column descriptions. He asks why the gap exists.

Anthropic's data team offers an explanation in "How Anthropic enables self-service data analytics with Claude" (June 3, 2026): coding agents perform well partly because codebases are legible, with READMEs, type signatures and docstrings. The team advises treating metadata as a first-class product. A warehouse can be just as legible, but only if column and table descriptions, canonical metric definitions, grain documentation (what one row represents), valid value ranges, lineage, ownership and model tiering are maintained with the same rigor as the transformations themselves. The team says this governance gives the agent context that helps it choose the right dataset.